The maintainer of an internal shared library is tired of making the same small fixes by hand, but she worries that an automated agent could change the main branch without anyone looking. Anthropic's AI-native SDLC playbook handles this in its CI/CD play by adding write steps behind the existing gates. Suitable jobs include fixing lint, updating generated docs, and addressing review comments via @claude mentions.

Anything the agent writes arrives as a pull request through branch protection, and the agent has no route to push to main. Execution is also sandboxed: agent jobs run in containers under a network policy, use short-lived scoped tokens, and hold no production credentials by default. The playbook places these write steps after the read-only ones, such as triaging a failed build, which the platform engineer sets up first.